A chief executive of a small startup is deciding which team should get AI agents first and assumes engineering is the universal answer. The 2026 State of AI Agents Report on claude.com asked in which functional areas respondents expected agents to have the biggest impact over the next 12 months. Software development led at 57%, customer service followed at 55%, then marketing and sales at 46% and supply chain, logistics and operations at 44%.

For companies of his size the picture differs. Only 41% of startups and small and medium businesses (SMBs) named software development, against 60% of mid-market companies and 61% of enterprises. In the startup and SMB group, customer service (52%) and marketing and sales (49%) both ranked above software development.